# Decision guide: which control fits your Auto mode requirement in Claude Desktop on 3P?

Auto mode, available with a model that supports it, has a safety classifier review Claude's actions and block those it considers risky. Several controls touch it, and they give different guarantees.

**A tool must be blocked for certain.** Use `disabledBuiltinTools`. Auto mode rules are applied by a model, and an `allow` rule can overrule a `soft_deny` rule, so they aren't the tool for a guaranteed block.

**A user shouldn't be able to approve an action after one block.** Write the rule under `hard_deny`. In Claude Desktop 19.39161.1 or later, once the classifier blocks a command in a Code session, Claude Code usually asks the user, and the user can allow it. That includes commands blocked by your own `soft_deny` rule. A command stopped by your `hard_deny` rule produces no such question, with one exception: after repeated blocks, Claude Code asks about any blocked call.

**Rules must reach a `claude` command in a terminal or in a session's shell.** That command doesn't get the `autoModeRules` key, which carries Claude Desktop's classifier rules. Deploy Claude Code's `autoMode` settings in Claude Code managed settings on each device. Where a session receives both, the lists are combined.

**Code sessions shouldn't have Auto mode at all.** Setting `autoModeEnabled` to `false` removes the mode from both tabs. For Code sessions there is a second route: a separately deployed Claude Code managed-settings file with `disableAutoMode` set to `"disable"` turns Auto mode off there, regardless of the `autoModeEnabled` value.